Room for a longer answer may be needed once a single Claude API request moderates a group of user messages, as the requested JSON holds an entry with categories and an explanation for each flagged message. A token limit chosen for shorter replies might therefore have to rise. How far it can go depends on the chosen model, since every Claude model has its own maximum output in tokens. The request parameter to adjust is `max_tokens`.